Logs from a freight-quote agent on Claude Opus 5.5 show successful responses, but its developer cannot tell whether earlier reasoning survived a recent change to message handling. He has been diffing request bodies by hand.

The Claude API's preserved-thinking prefix check covers this. It recomputes what preceded each thinking block (system prompt, tools, earlier messages) and requires a match with the block's `signature`. Two names matter. `prefix_mismatch_behavior` selects what a mismatch does: `"error"` fails the request, and `"drop_block"` loses the reasoning after the edit point while serving continues. `input_transformations` is what to log, along with any 400s.

The result of the check is documented per model, so he looks up Claude Opus 5.5 specifically. He also sets the field explicitly, because defaults differ by model and by surface, and an unset field can mean the check is recorded without being applied.